Developers who want Zoom meetings embedded in an Electron desktop application work with the Zoom Meeting SDK's Electron wrapper, which involves a Node addon wrapper, JWT auth, join/start flows, settings controllers and raw data integration. Anthropic's knowledge-work-plugins repository on GitHub has a skill for this job inside its partner-built Zoom plugin, a Claude plugin for planning, building and debugging Zoom integrations. Stored at `partner-built/zoom-plugin/skills/meeting-sdk/electron/SKILL.md`, the skill is named `zoom-meeting-sdk-electron`.